On a machine that has never synced claude.ai skills, a Claude Code `-p` run can pause for the skill list to arrive. This pause is bounded: it runs no longer than the milliseconds in `CLAUDE_CODE_SYNC_SKILLS_WAIT_TIMEOUT_MS` (default 5000), after which the first query goes ahead with whichever skills have arrived. The behavior comes from setting the environment variable `CLAUDE_CODE_SYNC_SKILLS` to `1`, which needs claude.ai authentication.

```powershell
$env:CLAUDE_CODE_SYNC_SKILLS = "1"
```